An on-call engineer at a sports-league scheduling app gets paged twice. The job that removes a former coach's record from the Claude API first hit a server error, then tried again and got "not found". The alert treats both results as failures.

Only the first deserved attention. The record is a user profile, removed with `DELETE /v1/user_profiles/{id}`. When a delete returns a server error, the right move is to retry it. A `404` on that retry means the first delete went through, because the user profile endpoints return a `404` for an ID once it has been deleted.

So the job's logic needs two success paths. One is a response that repeats the ID with `"type": "user_profile_deleted"`. The other is a `404` that follows an earlier server error on the same delete. Both mean that the coach's profile is gone.